Marisa covers corporate bonds at an asset manager. Each morning she needs three kinds of material: rating-agency research on the issuer, independent credit commentary, and a view of the risks in the issuer's country and industry. She would like all three available in Claude without setting up a separate link for each.

Fitch Solutions, a plugin listed in the Claude marketplace, addresses this. Its tagline is "Fitch credit intelligence, inside your AI workflow." According to the listing, it provides Fitch Ratings credit research and data, CreditSights intelligence, and BMI country and sector risk analysis. The listing says all three arrive "through a single, governed MCP connection," meaning one link between Claude and Fitch's content rather than three. Marisa can start from the "Add to Claude" button on the plugin's marketplace page.